**Where is the half-written text in a paused response?**

*My Resumable Messages response stopped at `max_tokens`, and `content` only has a thinking block. Where did the text go, and where's the token?*

A paused response under Resumable Messages, the Claude API beta for continuing long turns, separates finished work from unfinished work:

- `content` contains only complete blocks, here your thinking block.
- `incomplete_content` contains what was cut off, such as an `incomplete_text` item.
- `stop_details.resumption` has the type `available` and holds the resumption token.

That token stands for the incomplete block. So your partial text sits in `incomplete_content`, but you don't return it to the API. Send the complete blocks and the token, and the text block comes back whole.